At company inception, before a pivot decision or ahead of an investor pitch, a startup founder is advised to spend 1-2 weeks on initial planning and return to it every quarter. The suggested focus runs from ideation through parameters (Skills 1-4) and adds communication (Skill 8). This guidance is part of the nine-skill framework called scientific-problem-selection, a skill in the Bio-Research plugin of Anthropic's knowledge-work-plugins GitHub repository.